**Avoiding a runner for every comment**

A workflow triggered by `issue_comment` or `pull_request_review_comment` fires on new comments, including those unrelated to Claude. The Claude Code GitHub Action looks for its trigger phrase on its own before responding, but that check runs inside the job, after a runner has started. To stop the job earlier when `@claude` is absent from the comment, add this condition to it:

```yaml
if: contains(github.event.comment.body, '@claude')
```